**Making skill-creator available in the current Claude Code session**

After the skill-creator plugin installs, its skills may need a reload before the running Claude Code session can use them. You don't have to type that reload when the summary shows `Run /reload-plugins to apply.`, since Claude Code performs it itself. One case does need your input: a warning from the reload that your next message would re-read the conversation. To get the plugin's skills in the same session after that warning, enter `/reload-plugins --force`.